A site reliability engineer at a travel booking company exports the Anthropic organization's members from a shell script. Out of habit from other commands, he treats the number below as a batch size, then wonders why the export has only ten people.

```bash
ant beta:organization:users list --limit 10
```

This is the `ant` CLI calling Claude Platform's Admin API, which manages the organization, and here the flag means something different. On most `ant` list commands, `--limit` sets the page size and `--max-items` caps the results. On five Admin API lists, `--limit` itself caps the number of results:

- members
- invites
- workspaces
- workspace members
- API keys

His command therefore asked for at most ten members. That suits a quick look at the terminal, but a cap of ten is too low for his full export.